`permissions.blockWritesOutsideWorkingDirectories` does not cover shell commands in Claude Code. The setting makes Write, Edit, and NotebookEdit refuse paths outside the working directories, but it places no such limit on a command run in the shell. For that case, Anthropic's changelog gives a separate instruction: "Use sandboxing to limit where shell commands write."

```
permissions.blockWritesOutsideWorkingDirectories
```